**Recovering tool-call state after a dropped Managed Agents stream**

Once a stream drops, a Claude Managed Agents client should not rely on what that stream happened to deliver. The asyncio reference loop for custom tools in the Python SDK (beta; Python 3.11+, `anthropic` 2.19.0+) discards its records of seen events, calls and states on every connection and reconstructs them from the entire event history returned by `sessions.events.list`. Before rebuilding, it confirms the session is still usable and quits when the status is `"terminated"`, a value read from `sessions.retrieve`.

```python
terminated = (await sessions.retrieve(session.id)).status == "terminated"
```